**Glossary: the vocabulary of task budgets on Claude Platform**

These entries describe a beta feature that needs the `task-budgets-2026-03-13` header and a supported model, for example `claude-sonnet-5-5`, `claude-haiku-5-5` or `claude-opus-4-8`.

**Task budget.** An advisory token allowance that a developer states for Claude's full agentic loop. It spans thinking, tool calls, tool results and output. Claude draws on a running countdown of it to decide what to do first and to close out its work gracefully as the allowance shrinks.

**Agentic turn (agentic loop).** The unit that one budget covers: everything Claude does in response to a single user message that carries no tool results. A turn is different from an API request, since one turn can stretch over several requests.

**Budget-countdown marker.** The signal that tells Claude how many tokens are left in the current loop. It is injected on the server side throughout the conversation. Its value changes as Claude produces thinking, tool calls and output, and as it processes tool results. Claude paces itself by it.

**Server-side compaction during a turn.** Compaction summarizes conversation history, and it leaves the budget running. Whatever the turn consumed before the compaction still counts against the budget.

**Tokens from before the turn.** These do not count, even if a compaction at the start of a turn summarizes them. One limit applies today: that exclusion holds only for the budget carried across a server-side compaction. Earlier turns' history is still counted for as long as it remains in the context.